A startup's co-founder, Jonas, would rather not keep a long-lived secret in his repository just to run security scans. He is the admin of the company's Anthropic organization and wants to know where to begin.

The Claude Security Plugin's CI guide recommends workload identity federation for its GitHub Action, because it keeps no secret in the repository. An organization admin sets it up in the Claude Console:

1. Decide on a workspace. The guide recommends a standalone workspace for this job alone, with a monthly spend limit, rather than sharing the Default Workspace.
2. Open **Settings** → **Workload identity** → **Connect workload**.
3. For the issuer, choose **New provider** → **GitHub Actions**. If that tile reads **Registered**, choose **Registered issuer** instead.
4. After filling in the rule, choose **New account** as the target and name the service account.

Jonas then copies the organization, rule, service account and workspace IDs for his workflow.